**`ToolError` in the Anthropic Python SDK**

`ToolError` is the exception that tools in Anthropic's Python SDK raise for an expected failure. When a tool raises it, the tool runner sends the failure to the model as an `is_error` result. The rule that tools use `ToolError` this way is one of the conventions for raising errors in CLAUDE.md, the contributor guide of the anthropics/anthropic-sdk-python repository.